A podcast network has an agent tag topics across its back catalog, and when a job dies the log says only "failed." The developer wants a reason that support staff can read.

The job is a workflow run in Claude Managed Agents (beta): one execution of a program that the agent wrote to run many agents. Its last event, `workflow_run.status_ended`, carries a `result`, and a failed run's `result` nests the cause:

```json
{"type": "error", "error": {"type": "timeout_error", "message": "..."}}
```

The outer `type` says the run failed, and the inner `type` names the kind of failure. Here `timeout_error` means the run reached its lifetime limit. Other values include `program_error`, `thread_limit_error`, and `unknown_error`. The `message` is safe to log, so the developer writes it next to the event's `workflow_run_id` and the inner `type`.